**Resumable Messages: a checklist of use cases**

Resumable Messages, the Claude API beta in which a paused turn is finished by later requests, is meant for three cases. The first is volume: the turn needs more output than one request allows. The second is duration: the turn needs more time than one request allows. The third is a symptom: long responses stop in the middle of a sentence or in the middle of a tool call.